Asset, time down, symptom and fault codes are what Claude captures about a machine failure, whether a user describes it in conversation or a work order arrives through a maintenance export or a CMMS (computerized maintenance management system) connector. Sensor readings from around the failure come as a CSV exported from the plant historian on a schedule or on demand, and technicians' images are uploaded or drawn from M365. Add anything the two member skills, `breakdown-diagnosis` and `daily-production-report`, read on their own, and that is the input list for `breakdown-to-next-report` in Anthropic's Claude for Manufacturing plugin.